**Getting a Claude Code plugin into Anthropic's directory**

*What do I need to submit to Anthropic's directory, and does it only reach claude.ai users?*

You need two things: a GitHub repository that holds the plugin, and a paid claude.ai plan to submit from.

The reach goes beyond the claude.ai app. People add a directory plugin on claude.ai or in Cowork, and it then also loads in their Claude Code sessions through account sync.

Updates on this route are automatic, with one condition on timing: users receive a new version after the version you push has been published. That differs from the other two distribution options. With your own marketplace, automatic updates are off, and with a folder or `.zip` you send directly, recipients keep loading the copy they were given.